**No point delaying when nothing is running**

Claude has called `wait`, but your application has no async call in progress. Answer immediately, because there is no result that could show up. The picture changes when a call is running and `wait` is the response's only call. You then keep the Claude API wait call unanswered until a result is ready, a user message comes in, or the time limit runs out, whichever happens first. That deliberate delay is called holding the wait call.